**Q: Where do sponsor tiers sit in the Zoom Events permissions? I went looking for a sponsor scope when planning a page that shows an event's exhibitors.**

Look under exhibitors. The Zoom Events classic OAuth scope `zoom_events_exhibitors:read` views exhibitor information for an event, and the classic scopes reference in the Zoom plugin for Claude (anthropics/knowledge-work-plugins) associates three APIs with it: Get an exhibitor, List exhibitors and List sponsor tiers. For a page that displays an event's exhibitors alongside its sponsor tiers, this one read scope covers all three calls. Its admin variant, `zoom_events_exhibitors:read:admin`, lists the same three APIs.